An informative error message is what an application should send back to Claude when a tool fails during Claude API tool use. Its purpose is to let Claude adapt. If a `get_weather` call cannot resolve its location, a reply such as "No city named Sprngfield was found; supply a city and state" gives Claude something to act on. Reporting the failure clearly in this way is what handling tool errors gracefully involves.